Custom notification letter templates for the Prior Authorization Review skill (anthropics/healthcare repository) are created in four steps. The user makes a new template file, then customizes its letterhead, formatting and content. Next come the supported placeholders, bracketed tokens such as `[MEMBER_NAME]` that are replaced automatically. Finally the file is saved under a descriptive name, for example `medicare_approval_letter.txt`. Supported formats are plain text (`.txt`), Markdown (`.md`) and any other text-based format.